Kenji's webhook server keeps receiving requests from Claude Code whose `Authorization` header says "Bearer" followed by nothing. The token variable is set in his environment, and he has checked its spelling twice.

The likely cause is a missing allowlist entry on his HTTP hook, the `type: "http"` hook that POSTs event data to an endpoint. Header values support environment variable interpolation written as `$VAR_NAME` or `${VAR_NAME}`, but Claude Code resolves only the variables named in the hook's `allowedEnvVars` array. All other `$VAR` references remain empty.

Adding the variable's name next to the headers fixes it:

```json
{
  "type": "http",
  "url": "https://hooks.example.com/tool-use",
  "headers": {
    "Authorization": "Bearer $MY_TOKEN"
  },
  "allowedEnvVars": ["MY_TOKEN"]
}
```

If Kenji later references a second variable in a header, that name has to be listed in the array too.